**Q: My notes say schema-following responses only exist on Anthropic's own API and the cloud providers don't have them. Should I trust that?**

Your notes are wrong on this. Structured outputs, where you send a JSON schema and Claude's response follows it, have stable status on the Claude API and on six other platforms:

- Amazon Bedrock
- Amazon Bedrock (bedrock-runtime)
- Claude Platform on AWS
- Claude Models on Google Cloud (Anthropic managed)
- Claude Models on Google Cloud (Google managed)
- Microsoft Foundry

That gives you three routes on AWS, two on Google Cloud, and one on Microsoft, none of them in beta. You still need to choose a model that supports the feature, such as `claude-opus-5-6` or `claude-sonnet-5-6`.